Before writing a nightly inventory job, a platform engineer at a logistics firm wants one terminal command that shows him real data about what colleagues have published with Claude. The List Code Artifacts endpoint of Anthropic's Compliance API lists Artifacts owned by organizations under the parent organization, and a single curl call reaches it:

```bash
curl https://api.anthropic.com/v1/compliance/apps/code/artifacts \
    -H 'anthropic-version: 2026-10-21' \
    -H "Authorization: Bearer $ANTHROPIC_COMPLIANCE_API_KEY"
```

He stores the Compliance API key in the `ANTHROPIC_COMPLIANCE_API_KEY` environment variable first. The call sends two headers, one for the API version and one for the key. It returns only the first page, sorted by Artifact identifier, with a default maximum of 20 results. A page may be short or empty while `next_page` is still set, so a thin first reply does not mean the listing is finished.